An IT developer at a publishing house has been asked to pull the Compliance API's Activity Feed into an internal dashboard. The company uses Claude Platform on AWS, nobody has switched the API on yet, and she was about to ask for a way to enable it from her script.

Turning on the Compliance API happens in the Claude Console. Whoever does it needs two things together: the Admin role and the `UpdateComplianceSettings` IAM action. If she lacks either, she has to obtain it or ask a colleague who holds both.

Once the Compliance API is on, her dashboard can read the Activity Feed using AWS credentials. The Safety Cases API also becomes usable with AWS credentials at that point, and it is in beta.